An irrigation planner for farms reads soil moisture from 120 field sensors each morning. The developer's idea is to wrap all the readings in a single loop, expecting the whole batch to register as one call for throttling purposes.

A loop like that fits programmatic tool calling on the Claude API, where Claude writes code that invokes tools within a code execution container (tool version `code_execution_20260120` or later). It removes model round trips, but it does not merge the calls for rate limiting. Programmatic calls fall under the same rate limits as regular tool calls, and every call the code makes is counted individually.

A script that reads 120 sensors therefore counts as 120 tool calls. The developer should size the morning run by the number of calls inside the loop, however few code executions contain them.